**I only need reading material on Claude API latency for a team wiki. How do I stop `/claude-api latency-optimize` from launching a whole investigation?**

Say so after the subcommand. "Links are all I need" returns documentation links for the levers (latency-reducing changes) that fit your workload, each with a few words of description. The Reduce Latency page comes first, and any link whose page doesn't load is left out. "Just list the levers" returns the options that fit instead, usually a handful, one line each with what that option risks.

```
/claude-api latency-optimize links are all I need
```

With either request it asks no questions, edits nothing, runs nothing, drafts no plan and makes no closing offer. It gives you the list and stops.